`plugin_errors`, a field in the init message, was widened in version 0.3.341 of the Claude Agent SDK for TypeScript. It began to also list managed plugins that are missing because the plugin or its marketplace wasn't installed, so a check on this field can newly fail. The same release added a line on stderr when a marketplace or plugin from managed settings can't be installed. Apps that merge stderr into stdout will see that line.